How many tokens did one Claude Platform workspace use on each day of a week? Answering that in Python takes a start time, an end time, a bucket width of `"1d"`, the workspace's `wrkspc_` ID, and grouping on `workspace_id`. Those arguments go to the Usage and Cost Analytics API through the SDK's beta method `client.beta.organization.analytics.usage.list`, and a loop over the result reads the start time, workspace ID and total tokens of every row.

```python
import anthropic

client = anthropic.Anthropic()

rows = client.beta.organization.analytics.usage.list(
    starting_at="2026-09-01T00:00:00Z",
    ending_at="2026-09-08T00:00:00Z",
    time_bucket_width="1d",
    workspace_ids=["wrkspc_01JwQvzr7rXLA5AGx3HKfFUJ"],
    group_by=["workspace_id"],
)

for row in rows:
    print(row.starting_at, row.group.workspace_id, row.usage.total_tokens)
```